The developer of an HR system for a retail chain wants promotions to flow straight into the chain's Claude Enterprise organization. When someone becomes head of IT, the sync should make them an owner, and when they step down, it should demote them.

Only part of this is possible through the Admin API. In a Claude Enterprise organization, it assigns two roles, `user` and `managed`, and it does so when creating an invite or updating a member's role. It cannot assign the owner role or the membership admin role.

Administrative roles are assigned in claude.ai organization settings at https://claude.ai/admin-settings. The limit also covers the demotion: members who hold an administrative role cannot be modified or removed through the API. The sync can automate `user` and `managed` assignments with a `write:members` key and should leave administrative roles out.